HTTP 401 and HTTP 200 are the two status codes a sample Zoom webhook receiver sends back. A request whose signature is mismatched gets 401 along with the message "Invalid signature". A correctly signed one has `event` and `payload` extracted from its JSON body and then gets 200. The receiver in question is the Express.js `POST /webhook` quick start in the `setup-zoom-webhooks` skill, part of the Zoom plugin in anthropics/knowledge-work-plugins.

```javascript
// Mismatched signature
return res.status(401).send('Invalid signature');

// Valid request
const { event, payload } = req.body;
res.status(200).send();
```